A product manager at a hotel booking company wants guests to supply a few details before the support chat opens. Her team is building on Zoom Virtual Agent, and one engineer proposes using an entry ID instead of the campaign route.

The Entry ID Fallback Pattern in the partner-built Zoom plugin, found in the GitHub repository anthropics/knowledge-work-plugins, sets a narrow condition for that choice: "Use entry ID only when your flow requires pre-chat data collection that cannot be handled in campaign configuration."

The condition has two parts. The flow must actually require collecting data before the chat, and campaign configuration must be unable to handle that collection. Wanting pre-chat details satisfies only the first part. So the team checks whether the guest details can be handled in campaign configuration. If they can, the plugin's recommended Campaign-First Pattern applies. If they cannot, entry ID is the fallback.